Naming a risk such as customer concentration is only the start of a risk entry in a company research document. The entry needs a clear description, a note on likelihood and severity, and the factors that mitigate the risk. A quantified impact is also wanted, on the condition that quantifying it is possible. Claude receives this per-risk checklist from Step 6 (Risk Assessment) of Task 1 in the initiating-coverage skill, published in Anthropic's financial-services GitHub repository.